A trainer preparing a session for junior accountants wants worked examples of why a general ledger (GL) and a subledger disagree. The break-trace skill in the GL Reconciler plugin, from Anthropic's anthropics/financial-services repository, gives four example root-cause statements:

- **Timing break:** the GL posted on settle date (T+2) while the subledger posted on trade date, and the break will clear on 2026-05-07.
- **FX break:** the subledger used the WM/R 4pm rate and the GL used Bloomberg close, a break of 12 bps on the base amount.
- **Mapping break:** security ABC123 maps to GL account 11420 in the mapping table, but the subledger fed 11410, so it is raised to reference-data.
- **Duplicate post:** the subledger posted the trade twice (trade ids 88412 and 88419), so 88419 is suppressed.

They illustrate the one-sentence statements Claude writes.